Tomás works for an oral history archive. Years of recorded interviews sit in an S3 bucket, and volunteers upload new files each month. He needs text versions of all of them and asks which Zoom capability handles stored files rather than live calls.

The match is the Scribe Transcription Pipeline, a use case listed by the `zoom-general` skill of the partner-built Zoom plugin in Anthropic's knowledge-work-plugins repository. It transcribes uploaded files or S3 archives with Zoom AI Services Scribe, using either fast mode or batch jobs. Those two input types correspond to his monthly uploads and his existing archive.

The one required plugin skill is `scribe`. The `zoom-rest-api` and `zoom-webhooks` skills are both marked optional, so Tomás can begin with `scribe` and add either one if his design calls for it. The linked guide is `use-cases/scribe-transcription-pipeline.md`.